A pattern that seems visible while reading, such as newer studies concentrating on one topic and older studies on another, may turn out to be a coincidence. Before stating it in a literature review, the researcher can test it against all the papers collected. Continuing the conversation with Claude does this: asked whether the claim holds, Claude assesses if the trend is genuine, explains why or why not, and flags the papers that are exceptions to it or contradict it.